# How to report unacceptable behavior in the Anthropic SDK for Rust project

The Code of Conduct in the anthropics/anthropic-sdk-rust GitHub repository, the home of the Anthropic SDK for Rust, tells participants what to do when someone behaves unacceptably.

**Step 1: Compare what happened with the list of unacceptable behavior.** The Code of Conduct names five categories:

- Harassment, intimidation, or discrimination in any form.
- Trolling, insulting or derogatory comments, and personal or political attacks.
- Public or private harassment.
- Publishing others' private information without explicit permission.
- Other conduct that could reasonably be considered inappropriate in a professional setting.

The last category means that conduct can be unacceptable even when the first four do not name it.

**Step 2: Contact opensource@anthropic.com.** You can report behavior that you experienced yourself or behavior that you witnessed. The person who was targeted is not the only one who can send a report.

**Step 3: Know how the report is handled.** The Code of Conduct states that "All reports will be reviewed promptly and confidentially."

**Step 4: Understand the possible outcomes.** A participant who violates the Code of Conduct may receive a warning, a temporary ban, or permanent removal from project participation. The project maintainers determine which consequence applies. Maintainers are subject to the rules too: one who does not follow the Code of Conduct, or who does not enforce it, may face the same consequences.